Where should a request to Claude in Amazon Bedrock be processed? If any available AWS region is acceptable, dynamic routing over all of them gives the best availability at no extra charge, and Amazon Bedrock calls that endpoint type Global. If data residency means the request has to resolve to one region you name, expect to pay a 10 percent premium over the global price. That endpoint type is called Regional. Both types apply to the Messages API on `bedrock-mantle`.